Asking "What's the weather like in San Francisco?" while offering Claude a `get_weather` client tool, whose schema requires a `location` string, comes to an estimated 403 input tokens on `claude-opus-5-6`. In Python, Anthropic's SDK produces this figure when the tool definition goes into the `tools` argument of `client.messages.count_tokens`. Server tools other than the advisor tool would return an error there.

```python
import anthropic

weather_tool = {
    "name": "get_weather",
    "description": "Get the current weather in a given location",
    "input_schema": {
        "type": "object",
        "properties": {
            "location": {
                "type": "string",
                "description": "The city and state, e.g. San Francisco, CA",
            }
        },
        "required": ["location"],
    },
}

client = anthropic.Anthropic()
count = client.messages.count_tokens(
    model="claude-opus-5-6",
    tools=[weather_tool],
    messages=[{"role": "user", "content": "What's the weather like in San Francisco?"}],
)
print(count.json())  # { "input_tokens": 403 }
```